**People keep saying "give it a concrete spec." Concrete how? What does one actually cover?**

Take a desktop landing-page brief for Claude Sonnet 5, written for a supplement brand. It settles five areas:

- **Atmosphere:** cold and monochrome, with no bright accent colors.
- **Layout:** clear horizontal sections inside a centered max-width container, with generous margins.
- **Type:** a square, angular sans-serif with wider letter spacing than usual.
- **Buttons:** flat, with subtle hover changes.
- **Palette:** a closed list of hex values.

```text
Color palette should stay within this range:
#E9ECEC, #C9D2D4, #8C9A9E, #44545B, #11171B.
```

Claude Sonnet 5 follows explicit specs precisely, so a brief at this level of detail is one reliable way to replace the default visual style it might otherwise use on open-ended requests.